**`chat.distinct_conversation_count` and `sessions.distinct_session_count`**

`chat.distinct_conversation_count` is a field of `chat_cowork_unified_metrics` in List User Activity, an endpoint of the Claude Enterprise Analytics API. With the session counting change of November 20, 2026, which redefined when a Chat and Cowork unified chat counts as a session, a chat was counted in this field on every day it received a message, including a message that itself counted in the `sessions` object. The value could therefore be higher. Its counterpart, `sessions.distinct_session_count`, could also be higher, although some users could see it drop.